Repeated CORS (cross-origin resource sharing) errors to `log-external-gateway.zoom.us` should be treated as noise, with one condition, according to the Zoom Video SDK web troubleshooting guide in the partner-built Zoom plugin (anthropics/knowledge-work-plugins). The advice holds unless the errors are accompanied by actual join failures or media API failures. The guide's reasoning is that these errors are usually telemetry-only and leave the core session and media unblocked.